A graduate student has diagrammed his thesis argument on a shared board with Claude and wants an image of it to email to his advisor. He also has an older diagram saved on his laptop and hopes to load that file as a new board.

Claude Whiteboards, in beta on Pro, Max, Ultra, Team, and Enterprise plans, handles the first wish but not the second. To save a board as a file, he clicks "Share," goes to "Export," and chooses PNG. That gives him an image to attach to the email.

Importing is different: you can't import a board from a file. What he can do is add pictures and videos to a board, so a picture of the older diagram can be placed on a board alongside his other ideas.